**Q: I've reviewed plenty of demo APIs, so I assume the shipment route in Anthropic's Code Modernization Playbook is a bare handler with no checks or error handling. Correct?**

That assumption is wrong. In the playbook's sample TypeScript REST API, the real-time shipment creation POST route chains authentication, schema validation and rate-limiting middleware before the handler. The handler returns HTTP 201 with the new shipment's `id`, `status`, `trackingUrl` and `_links`, then broadcasts a `SHIPMENT_CREATED` event on an event bus for real-time notifications. A try/catch wraps the work and passes failures to `handleError`.

```typescript
this.router.post('/api/v2/shipments',
  this.authenticate,
  this.validateRequest(ShipmentSchema),
  this.rateLimit,
  async (req: Request, res: Response) => {
    try {
      const shipment = await this.createShipment(req.body, req.partner);

      res.status(201).json({
        id: shipment.id,
        status: 'CREATED',
        trackingUrl: `https://track.logistics.com/${shipment.id}`,
        _links: {
          self: `/api/v2/shipments/${shipment.id}`,
          events: `/api/v2/shipments/${shipment.id}/events`
        }
      });

      // Real-time notifications
      this.eventBus.broadcast(shipment.id, {
        type: 'SHIPMENT_CREATED',
        timestamp: new Date().toISOString(),
        data: shipment
      });
    } catch (error) {
      this.handleError(error, res);
    }
  }
);
```